**Q: I bought Claude Pro through an app on my phone a while back, and a friend mentioned Anthropic changed its terms in spring 2024. Did that have anything to do with people like me?**

Yes, app purchasers were the focus. The update to Anthropic's Consumer Terms of Service that took effect on May 1, 2024 added clarity about how you can pay for and manage a subscription to Anthropic's consumer services, Claude Pro being the example Anthropic gave, if you purchased that subscription via an app. Since your Claude Pro subscription came through an app, that clarification covers your situation. For the precise wording on payment and subscription management, read the updated Consumer Terms of Service in full, as Anthropic recommended.